**A reference implementation: anthropics/claude-desktop-buddy**

Claude for macOS and Windows can connect Claude Cowork and Claude Code to maker devices over BLE (Bluetooth Low Energy), so that hardware can display permission prompts, recent messages and other interactions. Anthropic's GitHub repository anthropics/claude-desktop-buddy holds firmware for one such device, a desk pet built on ESP32.

The repository's CONTRIBUTING.md defines the project as a reference implementation, which it explains as "a worked example of one device that speaks the BLE protocol described in REFERENCE.md." The same file states that the repository is not an actively maintained project.

Two parts of the repository have different standing. The first is the protocol, which CONTRIBUTING.md calls "the stable surface." It is written down in `REFERENCE.md`, a file that the README describes as covering the Nordic UART Service UUIDs, the JSON schemas and the folder push transport. CONTRIBUTING.md names that file as the contract. The second part is the firmware, which is described as "just one way to honor it." The README makes a matching point to people building their own device: they don't need any of the code in the repository and can go to `REFERENCE.md` for the wire protocol.

The contribution policy fits this division. CONTRIBUTING.md opens with the sentence "The best contribution is a fork." A fork is a developer's own copy of the repository, changed independently of the original. The maintainers say they would rather a developer build the thing that developer wants than bend the existing device into it.